# A checked move compared with an optimised schedule

The daily-production-report skill, part of Anthropic's Claude for Manufacturing plugin, separates two kinds of scheduling help and offers only one. Its reference file `reschedule-scope.md` puts them side by side:

| Out of scope | In scope |
|---|---|
| Re-optimising the day | One or two specific moves |
| Sequencing every job across every cell | Moving one job, and tracing what that displaces |
| Balancing load across the plant | Naming what still misses its date after the move |
| Anything presented as optimal | Something presented as checked, with the checks listed |

**Why the left column is excluded.** The skill's reschedule proposal is explicitly not finite-capacity scheduling. The file treats an optimal shop schedule as a constraint-optimisation problem and argues that a language model given that problem will return something plausible-looking that quietly breaks constraints. In the file's view, returning nothing would be better, because a scheduler who accepts such a schedule meets the violation on the floor.

**How the two treat consequences.** A checked move has to show its damage. It lists every job it pushes and where each one lands, then names the commitments that remain unmet. A clean result is treated as a warning sign: of all proposals, the one claiming that nothing misses deserves the most distrust.

**Where a checked move could turn into a schedule.** Moves are proposed for each significant exception and not for the whole day. Three exceptions might each need a move, with all three wanting cell B. Each move may work alone while the set conflicts. The skill's instruction to Claude in that case is to state that the moves interact, present them separately with the conflict named, and stop there.